For a lawyer to act on a vendor contract review in one pass, each flagged problem needs concrete wording to swap in, severity ratings need to separate serious issues from minor ones instead of marking all of them Critical, and the review needs to say by name who approves, not just "escalate to legal". Claude is told to verify these three points before delivery by the checklist in vendor-agreement-review, a skill of the commercial-legal plugin in Anthropic's claude-for-legal repository.